# Worked example: reading a Create Session response

A developer calls `POST /v1/sessions` in the Claude Managed Agents beta with `"agent": "agent_011CZkYpogX7uDKUyvBTophP"` and wants to confirm what the new session is equipped with. An excerpt of the HTTP 200 body:

```json
{
  "id": "sesn_011CZkZAtmR3yMPDzynEDxu7",
  "type": "session",
  "status": "idle",
  "agent": {
    "id": "agent_011CZkYpogX7uDKUyvBTophP",
    "name": "My First Agent",
    "version": 1,
    "skills": [
      {"skill_id": "xlsx", "type": "anthropic", "version": "1"},
      {"skill_id": "skill_011CZkZFNu9hAbo3jZPRgTmx", "type": "custom", "version": "2"}
    ],
    "tools": [
      {
        "configs": [],
        "default_config": {
          "enabled": true,
          "permission_policy": {"type": "always_ask"}
        },
        "type": "agent_toolset_20260401"
      }
    ]
  },
  "vault_ids": ["vlt_011CZkZDLs7fYzm1hXNPeRjv"]
}
```

The `sesn_` prefix and `"type": "session"` identify the object, and `"idle"` means the agent is waiting for input. The excerpt omits other top-level fields: `environment_id`, `title`, `resources`, `outcome_evaluations`, `budget`, `async_tools`, `metadata`, `stats`, `usage` and `deployment_id`, among others.

Although the request held nothing more than an ID string for the agent, `agent` comes back as a complete definition. The full response also lists its `description`, `model`, `system`, `mcp_servers`, `execution_identity` and `multiagent`.

Under `agent.tools` sits the Managed Agents toolset, typed `agent_toolset_20260401`. Its `configs` array is empty, and its `default_config` is enabled with the permission policy `always_ask`.

Two skills are attached, and `type` tells them apart. `xlsx` is `"anthropic"`, an Anthropic-managed skill. The entry with the `skill_` ID is `"custom"`, a user-created skill. Each has its own `version`, written as a string.

Finally, `vault_ids` shows one vault attached at creation. Had none been supplied, the array would be empty.